An example length of 200–400 words keeps the 30-day content brief actionable instead of essay-length. Within that space it opens with an executive summary of 1–2 sentences, followed by "Push hard", where the top 2–3 products each get a content angle such as an ROI case study or a how-to video. Four more headings complete the six parts: "Hold steady", "Reposition or pause", "Seasonal opportunities" and "Recommended offers". This structure is set by the content-strategy skill in Anthropic's Small Business plugin.